**I'm writing some automation around workload identity federation for our Claude API organization. How do I add a new federation rule, and how do I check which rules already exist?**

The collection path `/v1/organizations/federation_rules` handles both jobs. Send a `POST` to it to create a federation rule, and send a `GET` to it to list the federation rules:

```
POST /v1/organizations/federation_rules
GET  /v1/organizations/federation_rules
```

Your automation needs an OAuth access token with the `org:admin` scope for both requests. That token can come from `ant auth login --scope org:admin` or from a workload identity federation rule. An Admin API key won't work on these two endpoints.